Persian, Khmer, Lao, Sinhala and Malayalam text may appear broken or out of order in command output in VS Code with Claude Code 2.1.329, because hidden characters and control sequences, plain colors excepted, are displayed as symbols. In permission prompts, pressing Down on the final item no longer wraps around to Yes. A user who declined the trust prompt can get it back with no window reload through Review trust, offered on a line above the message box.